**Testers see `mv_crd` in the permission prompt**

Beatrix's beta testers complain that Claude asks them to allow something called `mv_crd` when they use her kanban MCP App, an interactive UI that her MCP server renders in Claude. Nobody knows what it means.

`mv_crd` is an app tool, registered in the app's view so that Claude can move cards on screen. The approval prompt names the connector and the tool's `title`, and it falls back to the `name` when no `title` is set. She adds one to the definition she passes to `app.registerTool` in the MCP Apps SDK for TypeScript:

```ts
{
  title: "Move card",
  description: "Move a card to another column on the board in this view.",
  inputSchema: z.object({ card: z.string(), column: z.string() })
}
```

Users can also read the values Claude is sending, the `description`, and the tool's inputs, so she writes those for people too. App tools aren't available in every organization or conversation.